A return that looks about ten times better than an industry could realistically deliver is a reason to stop and inspect the inputs before reporting it. Such a result often means that a figure from one skill's wider scope, such as whole-company revenue, was fed into another skill's narrower calculation, such as online ad return. Treating an order-of-magnitude outlier as that warning sign is advice from the chain-seams guide in Anthropic's Small Business plugin.